**`code_execution_20260521`, `code_execution_20250825` and Agent Skills**

`code_execution_20260521` and `code_execution_20250825` are versions of the Claude API code execution tool, and Agent Skills work with either one. Skills, which give Claude specialized expertise such as document creation, need code execution enabled, but any current version of the tool satisfies that need. The version is chosen through the tool's `type` value in the `tools` parameter of a Messages API request. For example, this Python SDK argument selects the `code_execution_20250825` version:

```python
tools=[{"type": "code_execution_20250825", "name": "code_execution"}]
```